Not every `429` status gets an automatic retry in Claude Code. When a gateway returns one because a spend limit was reached, the response is not a throttle and Claude Code leaves it unretried. Temporary throttling is what Claude Code does retry. On a claude.ai subscription sign-in, that covers 429 throttles lacking the plan's quota headers, a case that versions before v2.1.199 retried for API key and Enterprise sign-ins alone.